`stream` sits outside the cached prefix in Claude prompt caching: it is a transport option, so changing it has no effect on the cache match. This matters for the keep-alive on Claude Fable 5.2 and Claude Fable 5.1, the repeat request that refreshes an idle entry. The following pair is rejected:

```json
"max_tokens": 0,
"stream": true
```

An application that normally streams drops streaming for the keep-alive alone, at no cost, and goes back to streaming for its real requests.